A graduate student tackling a grid-covering problem put the gaps along the diagonal because it looked tidy, and his bound doesn't match the expected answer, which contains a square root.

According to solver_heuristics.md in Anthropic's math-olympiad plugin, answers involving √n or log n often come from a structure that is not the obvious or symmetric one. The diagonal, the identity or the "natural" choice frequently gives the worst case, because it clusters the constraint in a way that prevents large substructures.

Pure-reasoning solvers are told to try deliberately breaking the symmetry before calling the symmetric choice optimal: spread the gaps out in grid problems, and consider sequences that are not constant or linear. Deep-mode agents are told to brute-force n=3..8 before theorizing. If the formula that fits is n+c√n instead of cn, the structure has √n-sized blocks.